Suppose an application has to pull the main terms out of a contract, help translate a brochure, make sense of the tables in a quarterly earnings report, or turn a document's contents into a structured format. These jobs share one need: a model that reads a PDF and answers questions about everything on its pages, pictures and charts as well as text. On Claude Platform, the feature that covers this need is called PDF support, and it works on PDFs that the developer supplies to Claude.